**Q:** Our Go queue worker processes support tickets with Claude Managed Agents. For each ticket it creates an agent, then a session. After a week we have thousands of identical agents. What did we get wrong?

**A:** The agent creation call is in the wrong place. In Managed Agents, an agent is a persistent object, so one agent serves many sessions. Call `client.Beta.Agents.New` once, save the ID it returns, and hand that same ID to each later `client.Beta.Sessions.New` call.

Agent creation must stay out of the request path, and your per-ticket code is that path. In production, the create call belongs in setup. The worker then reads the stored ID and opens a session per ticket, filling the session's agent field like this:

```go
Agent: anthropic.BetaSessionNewParamsAgentUnion{OfString: anthropic.String(storedAgentID)},
```